**What Claude's GitHub Integration Reads from a Repository**

The GitHub integration is a feature of the Claude apps that lets Claude read code and answer development questions with that code as context. A user can add a repository to one conversation, or add chosen files and folders to a private project, meaning a project that hasn't been shared with other people. A project is a workspace in which a set of chats share the same background documents. The integration is built into Claude and has its own management page at https://claude.ai/customize/connectors/integration-github. That page is where the integration is managed both before and after a user has connected it.

Three kinds of material reach Claude from a repository: file names, file contents, and branch content. Four kinds stay behind on GitHub: commit history, pull requests, issues, and repository metadata. This boundary decides which questions the integration can support. "Where is the retry logic, and what happens when it gives up?" depends on file contents, so Claude has the material it needs. "Which pull request introduced the retry logic?" depends on information that the integration never retrieves.

Currency is a second consideration for projects. Code on GitHub keeps changing after its files are added to project knowledge, so the recommended habit is to refresh the GitHub sync periodically. Two moments matter most: just before a new analysis, and just after major changes to the repository. Selecting **Sync now** on the repository in project knowledge fetches the latest changes. A sync updates the code that Claude reads, but it doesn't widen what is retrieved, so commit history remains out of view afterward.